Two weeks after a marketing agency moved Claude Desktop to the Enterprise Admin Console, its admin turned on history migration because staff missed their old work. Soon an account manager saw his Monday digest listed twice.

Timing explains it. The **Automatically import earlier third-party sessions** switch, on the **Capabilities** page, should be set before users sign in. Turned on afterward, it makes each device migrate the next time the app starts, and any scheduled task a user had made again in the meantime then appears twice. The earlier copy can arrive turned off, or both copies can run, so the admin should ask everyone to check their scheduled tasks. Turning the switch off later doesn't undo anything: devices that already migrated keep their items.